# Finding out which credential Claude Code had rejected

Two different credentials can sit behind Claude Code's `API Error: 401 Invalid authentication credentials`: a saved login, or an `ANTHROPIC_API_KEY` that was approved for use. A revoked login is replaced by signing in again, while a rejected key has to be rotated or unset. Because the right repair depends on which one Claude Code is using, check that first by running `/status`.